Registering a tracer provider is only part of the OpenTelemetry setup for a Go application that calls the Claude API. Out of the box, OpenTelemetry for Go has no propagator in place. The consequence is that requests from the Anthropic Go SDK go out without a `traceparent` header, and the API's spans cannot be joined to the application's trace. One extra line beside the provider registration fixes this, and the function involved is `otel.SetTextMapPropagator`:

```go
otel.SetTracerProvider(provider)
otel.SetTextMapPropagator(propagation.TraceContext{})
```